**Outcomes of the second refresh request**

The second request is the one immediate retry allowed when a Linked billing refresh (Claude Platform OAuth, a Beta Service) might have worked. If `auth.claude.com` answers it with new tokens, store those and use only those. Any other result closes the matter: a different response, no answer, or a retry that can't go out in time all mean that the refresh token isn't sent again. With the lost answer unrecoverable, stop refreshing that customer and link them again. A read timeout leads straight to that same step.